**Q: My Claude Code skill runs fine when I type its slash command, so the YAML at the top must be valid, right? Claude still never uses it automatically.**

That conclusion doesn't hold. When the frontmatter YAML in `SKILL.md` is malformed, Claude Code still loads the body of the skill, but with empty metadata. Typing `/skill-name` therefore keeps working, while Claude has no `description` to compare with your request. Your symptoms fit that case.

To see whether it's the cause, start Claude Code with the debug flag, which shows the parse error:

```bash
claude --debug
```

Correct the YAML that the error points to so that Claude can match against the description.